**Vendor keys for the road trip planner quickstart**

The road trip planner quickstart in Anthropic's `claude-quickstarts` repository needs two vendor API keys besides Anthropic authentication. `NATIONAL_PARK_SERVICE_API_KEY` is free and is emailed instantly after you sign up at https://www.nps.gov/subjects/developer/get-started.htm. `WINDY_API_KEY` comes from the free tier of Windy's point-forecast product, documented at https://api.windy.com/point-forecast/docs. Both go into a `.env` file created from the example file:

```bash
cp .env.example .env   # then fill in the two vendor keys
```